Hardware is the obstacle for a small animation studio. Its render-farm nodes, joined into a self-managed Kubernetes cluster, can run neither gVisor nor Kata, and the studio still wants agents that rename assets and patch scene scripts.

Self-hosted Claude Managed Agents normally places each session's shell and file tools in a sandbox pod on a sandboxed runtime. For Amazon EKS, Azure Kubernetes Service (AKS), and generic clusters, the ones selected with `platform: eks`, `aks`, or `generic` in `cma-values.yaml`, there is a fallback when the nodes can't run gVisor or Kata: the sandboxes can run under `runc`.

The price is weaker isolation. Under `runc`, a sandbox shares the kernel of the node that it runs on. The studio has to weigh that against the code its agents will execute. The cluster still needs the upstream Agent Sandbox controller with its extensions and NetworkPolicy enforcement.